# FAQ: managing saved environments in the Claude Desktop Code tab

A saved environment is an entry in the Code tab's environment selector that remembers where Claude runs.

**I see local and SSH environments I never created. Where did they come from?**
Claude Desktop made them. On your first visit to the Code tab in the current layout, it creates up to eight, based on the local and SSH folders you used most in the last month. You are free to edit or delete them.

**How do I start a session from one?**
Select its entry in the environment selector.

**How do I change or remove one?**
Hover over the entry and click the gear icon. For a local or SSH environment, **Edit environment** contains a **Delete environment** button. Cloud environments are handled differently: you archive them.

**My prompt box is in the middle of the window. Where is the list?**
Open the folder menu, the first control under the prompt box, and look in its **Environments** submenu. The **New environment** option is there too. If you have not started any session yet, start one in any folder so that the submenu shows up. When making a local or SSH environment from here, select **Open a folder** if it is offered, choose the project folder, and reopen the folder menu.

**The environment appears above my prompt box, and I have no saved local environments.**
That placement marks the earlier layout, which doesn't include saved local environments. To give local sessions environment variables there, use the local environment editor: hover over **Local** and click the gear icon.